`delivery_health.traces` is a read-only attribute that version 0.2.0 of the Anthropic Terraform provider (2026-12-15) added to `anthropic_beta_telemetry_destination` and its two data sources. It holds three values:

```hcl
delivery_health.traces.last_error
delivery_health.traces.last_error_at
delivery_health.traces.last_success_at
```

The same version deprecated the three attributes of the same names directly under `delivery_health`. In 0.2.0 those older attributes still held their values; version 0.3.0 (2026-12-16) removed the deprecated fields.